**Q: Claude Code stopped before rewriting a file, with an error containing `in one call, so a Write could lose`. How do I get the change through?**

You have two options. Write, Read and Edit are Claude Code's tools for writing, reading and editing files, and the fix involves the latter two.

1. Ask Claude to read the whole file in one Read call. A single call covering the entire file is what matters here.
2. Ask Claude to use the Edit tool instead of Write.

Either request is a valid response to a message that contains `in one call, so a Write could lose`. For example: "Read the whole file in one Read call," or "Use Edit for this change."